# Devices and Plans in the Zoom Phone API Inventory

Anthropic's knowledge-work-plugins repository on GitHub contains a partner-built Zoom plugin for Claude, under `partner-built/zoom-plugin`. One of its reference files, `skills/rest-api/references/phone.md`, is an endpoint inventory for the Zoom Phone API. It mirrors Zoom's official API Hub OpenAPI document, and its paths are relative to the base URL `https://api.zoom.us/v2`.

Operations are grouped under tags, and each has an HTTP method, a path, a summary and an operation ID, the name that identifies it. Seven of the tags are Phone Devices (11 operations), Phone Numbers (8), Phone Plans (2), Phone Roles (11), Private Directory (4), Provider Exchange (5) and Provision Templates (5).

## Phone Devices

The device collection sits at `/phone/devices`. A GET request there lists devices (`listPhoneDevices`), and a POST request adds one (`addPhoneDevice`). Appending an ID gives `/phone/devices/{deviceId}`, where GET returns the device's details (`getADevice`), PATCH updates it (`updateADevice`) and DELETE removes it (`deleteADevice`).

Three more operations in the tag concern particular kinds of hardware. Deskphones are synced with `POST /phone/devices/sync` (`syncPhoneDevice`). One desk phone is rebooted with `POST /phone/devices/{deviceId}/reboot` (`rebootPhoneDevice`). Smartphones have their own list outside the `/phone/devices` path, at `GET /phone/smartphones` (`ListSmartphones`).

## Phone Plans

Phone Plans is the smallest of these seven tags, with two operations that both use GET. Calling plans come from `GET /phone/calling_plans` (`listCallingPlans`), and plan information comes from `GET /phone/plans` (`listPhonePlans`). The tag has no POST, PUT, PATCH or DELETE operation.